The Benchling integration in Claude is available to Benchling customers who meet three criteria. Benchling AI (Deep Research) must be enabled in their tenant. They need API access, specifically the V3 APIs, including the AI Agents endpoint. Benchling remote MCP must also be enabled for their tenant. Benchling's MCP Server Documentation gives more details on access.